**Q: `sandbox.ripgrep` is just a pointer to a tool. Surely Claude Code doesn't make users approve that when we deliver it from the admin console?**

It does, in sessions where Claude Code asks for approval of server-managed settings (for example, interactive sessions using an API key, `CLAUDE_CODE_OAUTH_TOKEN`, or a Claude apps gateway sign-in). Three sandbox binary settings fall under the rule: `sandbox.bwrapPath`, `sandbox.socatPath`, and `sandbox.ripgrep`. Each one names an executable that Claude Code then runs, which is why the user has to consent first. A user who rejects them sees Claude Code exit. The dialog is skipped on v2.1.315 or later for qualifying Team or Enterprise claude.ai logins saved by `/login` or `claude auth login`.